On Docker Compose, a single command makes the restored data of self-hosted Claude Managed Agents available under the database name your server already uses. It sets the current database aside with an `_upgraded` suffix and moves the `_restored` database into the original name, using two `ALTER DATABASE` statements sent to `psql` inside the `postgres` container:

```bash
docker compose exec -T postgres sh -c 'psql -U "$POSTGRES_USER" -d postgres \
    -c "ALTER DATABASE $POSTGRES_DB RENAME TO ${POSTGRES_DB}_upgraded" \
    -c "ALTER DATABASE ${POSTGRES_DB}_restored RENAME TO $POSTGRES_DB"'
```